**My cost calculator hardcodes cache reads at 10% of the input price for every Claude model. That's still right, isn't it?**

No, the rate for a prompt cache read (reusing prompt content that was already cached) depends on the model, so your calculator needs a per-model value. As a share of each model's base input price:

- **2.5%:** Claude Fable 5.2, Claude Mythos 5.2, Claude Fable 5.1, Claude Mythos 5.1
- **5%:** Claude Opus 5.6, Claude Opus 5.5, Claude Sonnet 5.6, Claude Sonnet 5.5
- **10%:** other models, such as Claude Opus 4.8

Your constant gives the correct $0.50 per million tokens for Claude Opus 4.8, whose input price is $5. On Claude Opus 5.6, 5% of the $4 input price is $0.20, and a flat 10% would double that estimate.